**`routes` in the MCP tunnel proxy**

`routes` is a required proxy field in MCP tunnels on Claude Platform (research preview). Its type is a flat string map, `map[string]string`, not a list. Each key is a subdomain or full hostname, and each value is an upstream URL.

```yaml
routes:
  wiki: http://10.0.0.5:8080
```

Lookup has two steps. The proxy first tries an exact match on the incoming hostname. It then strips the suffix held in `tunnel_domain`, the tunnel's base domain, and matches the remaining subdomain.